**We're on Claude Enterprise, so I've been assuming the whole Claude Tag API is open to us whatever our compliance configuration is. Does something like zero data retention change that?**

It does. Claude Enterprise is the requirement for access to the Claude Tag API, the beta API for changing and auditing how Claude behaves in Slack channels and workspaces. But an organization under a restricted compliance configuration, with zero data retention as one example, may send just two kinds of request: `GET` and `DELETE`. Every other HTTP method is unavailable to it. Note that the limit is not read-only access, since `DELETE` stays allowed. Check whether your organization has such a configuration before you plan automation that needs other methods.